`--hold-idle-file` is a Claude Code self-hosted runner flag, available in v2.1.311 or later, that keeps an idle session until processes it left on the host have finished, such as `nohup` jobs. The hold depends on the host continuing to touch the named file. The setup assumes a non-root runner on a host. Sessions on a runner that runs as `root` can touch the file themselves, so move the runner to a dedicated user first. Self-hosted environments are in public beta on Team and Enterprise plans.